**What exactly is ClickHouse Cloud, the one in the Claude Marketplace?**

ClickHouse Cloud is a fully managed analytical database, meaning a database service for analytical queries that the vendor operates for you. In the Claude Marketplace it appears under the category "Analytical Database" and carries the label "Powered by Claude". Its listing names two kinds of workload that the service is meant for: AI applications and real-time analytics. The listing also claims sub-second query performance at any scale. That performance figure is the listing's own description of ClickHouse Cloud. The Claude connection comes through ClickHouse Agents, a conversational feature built into ClickHouse Cloud that Claude powers.